**Q: I assumed `ticket-deflector` in the Claude Small Business plugin just fires off canned auto-replies. Is that right?**

No, its replies are drafts, and they are built from the customer's own details. The `ticket-deflector` skill reads a customer email, looks up that customer's order and history, and drafts a reply matched to the situation. As with the rest of the plugin, Claude shows you the result before anything sends.

By default the skill works with Atlassian, Gmail, HubSpot, Notion, PayPal, RingEX Chat, Shopify, Square, Stripe and Zoho Desk. You can add the plugin in Claude on the web or in the desktop app on a Pro, Max, Ultra, Team, or Enterprise plan.